**I'm new to Claude plugins. Inside Crossword Puzzle Maker there's something called crossword-puzzle-maker. When is that part meant to be used?**

`crossword-puzzle-maker` is one of the two components of Pagespool's Crossword Puzzle Maker plugin in the Claude marketplace. Its description says to use it "when someone wants a crossword puzzle to print". The description names four kinds of starting material: a list of words, a topic, a vocabulary unit, or facts about a person. It also gives example occasions, including a worksheet for a class, practice for a language and a birthday. A request for a printable puzzle built from this week's vocabulary unit fits that description, and so does one built from facts about a friend.